A two-sentence answer from the Claude API can arrive with an output token count far larger than two sentences would need. This is expected when Claude thought before replying. The full thinking is counted as output, but what comes back for display is either a summary or nothing. To learn how much of the count belongs to thinking rather than to the answer, check this field in the response:

```text
usage.output_tokens_details.thinking_tokens
```